Bigdata.com's Claude marketplace listing includes five watchlist tools: `bigdata_create_watchlist`, `bigdata_get_watchlist`, `bigdata_edit_watchlist`, `bigdata_delete_watchlist` and `bigdata_watchlist_search`. A watchlist is a saved list of names that a user follows. Four of the tool names place a verb before `watchlist` (create, get, edit and delete), while `bigdata_watchlist_search` puts `search` at the end.